**The VS Code plan preview in Claude Code 2.1.47**

The plan preview in VS Code received three improvements in Claude Code 2.1.47, released February 18, 2026. First, it updated automatically as Claude iterated on the plan. Second, commenting was enabled only once the plan was ready for review. Third, rejecting a plan left the preview open, so that Claude could revise the plan.